**Any real example of the Claude Code security review action catching SSRF?**

Anthropic described one from its own code in its August 6, 2025 announcement of automated security reviews. An engineer had built a proxy system to enable secure management of internal credentials. The security review GitHub action for Claude Code, which analyzes pull requests when they are opened, automatically flagged that this proxy was vulnerable to SSRF attacks. Anthropic said that it promptly fixed the issue.